While chasing an intermittent fault in a real-estate listing agent, a developer finds the server output too thin. She wants finer detail, lines that her `jq` filters can read, and the reasons behind failed responses.

Three settings on a self-hosted Claude Managed Agents server cover this. `logging.format` is `text` unless set to `json`. `logging.level` is the lowest level written: `info` by default, with `debug`, `warn`, and `error` as the alternatives. `logging.errors` defaults to `false`, which keeps the error messages of `4xx` and `5xx` responses out of the log.

```yaml
logging:
  format: json
  level: debug
  errors: true
```

Before turning on the last one, she should know that an error message can quote a value the client sent, so such values may appear in the log. The change takes effect once the servers are restarted.